Will tracing a Claude API request from the terminal put the API key on screen? With the `ant` CLI it does not. The printed request keeps the header name `Authorization` and the word `Bearer`, and shows `<REDACTED>` in the position of the key. This masked line is what `ant` produces when a command runs with the `--debug` flag, which prints the HTTP request and response, headers and body, to stderr.

```bash
ant --debug beta:agents list
```